A Claude Managed Agents (beta) session whose consumption comes to $1.87 at public list rates reports it as `{"amount": "187", "currency": "USD"}`. The amount is a string, it is a whole number, and its unit is cents, so reading "187" as dollars overstates the cost a hundredfold. This cumulative figure is found in the session object's `usage`, in the field `list_cost`.